IAM for access control, SigV4 or an API key for authentication, and AWS Marketplace for the bill can sit in front of Claude models that Anthropic itself manages. A developer set up this way gets the complete Anthropic platform from an AWS account, apart from some feature limitations, and that covers code execution, Agent Skills, beta features and the Messages API. The commercial integration that provides this is called Claude Platform on AWS.